Every night at 3 a.m., a library-catalogue vendor runs a cleanup job from Java with no one at the keyboard. To keep it moving, a developer drafts a handler that says yes to whatever the agent asks. The job uses Claude Managed Agents (`client.beta()`) with the `auto` permission policy, available in Java SDK 2.63.0 and later and set with `.permissionPolicy(BetaManagedAgentsAutoPolicy.builder().build())`. Under this policy a tool call can pause for approval, and the event loop that streams session events supplies the answer.

The drafted handler needs to change. When nobody is watching a run, paused calls are answered with `deny`. Answering `allow` to every paused call is never the right approach. For the nightly cleanup, the event loop therefore replies `deny` each time a call pauses.